# Glossary: streaming names in the Anthropic PHP SDK

The terms below describe streamed Claude API responses in the Anthropic PHP SDK, v0.5.0 or later.

**`RawContentBlockDeltaEvent`.** A stream event whose `delta` property holds a new fragment of content. Its namespace is `Anthropic\Messages`.

**`TextDelta`.** The delta type for text, found in the same namespace. Code prints `$event->delta->text` after confirming the type of the event and the type of its delta:

```php
if ($event instanceof RawContentBlockDeltaEvent && $event->delta instanceof TextDelta) {
    echo $event->delta->text;
}
```

**`InputJSONDelta`.** The delta type for the input of a tool call as it arrives.

**`partialJSON`.** The property of `InputJSONDelta` that contains one piece of tool input. The letters `JSON` are all capitals: `$event->delta->partialJSON`.

**`Beta`-prefixed classes.** The event and delta classes used by streams on `->beta->messages`. They belong to `Anthropic\Beta\Messages` and replace the non-beta classes in `instanceof` checks on those streams.

**`MessageAccumulator`.** The helper that builds a complete message out of events. Unlike the event classes, it is imported from `Anthropic\Lib\Streaming`:

```php
use Anthropic\Lib\Streaming\MessageAccumulator;
```

**`forMessages()` and `forBetaMessages()`.** Static constructors of `MessageAccumulator`. The endpoint decides which applies: the first serves `$client->messages`, the second serves `$client->beta->messages`.

**`accumulate($event)`.** The first of the accumulator's three instance methods to be called. It receives every event from the `foreach` over the stream.

**`isComplete()`.** The second call, made once the loop has finished. A false result indicates that the stream ended early.

**`message()`.** The third call. It returns the assembled message, including the stop reason, usage and parsed tool input. That tool input is empty when it was not valid JSON and must be validated before the tool runs.